**Does prompting a silent agent help, and does it cost more?**

Long silent stretches appeared in about half as large a share of coding tasks once a reminder was added, according to Anthropic's testing, and no measurable change in cost came with it. The model in those tests was Claude Opus 5.5. What produced the result was a short request for a progress update, sent after several tool-calling steps with nothing shown to the user. On the Claude API that request takes the form of a turn-scoped system message, a beta `system` entry with `"clear_at": "next_user_message"`.